**Preventing mail sends, event creation, and SharePoint uploads in Claude Desktop on 3P**

To keep Claude from sending mail, creating events, or uploading SharePoint files through Anthropic's remote Microsoft 365 connector, an administrator marks `outlook_send_mail`, `outlook_create_event`, and `sharepoint_upload_file` as `"blocked"`. Two values come from the organization's Microsoft Entra tenant: its own app registration's client ID goes in `clientId`, and the Directory (tenant) ID goes in `tenantId`. The result is this `managedMcpServers` entry named `m365`:

```json
{
  "name": "m365",
  "url": "https://microsoft365.mcp.claude.com/mcp",
  "transport": "http",
  "oauth": {
    "clientId": "APPLICATION_CLIENT_ID_FROM_STEP_2",
    "tenantId": "DIRECTORY_TENANT_ID",
    "scope": "api://07c030f6-5743-41b7-ba00-0a6e85f37c17/access_as_user offline_access"
  },
  "toolPolicy": {
    "outlook_send_mail": "blocked",
    "outlook_create_event": "blocked",
    "sharepoint_upload_file": "blocked"
  }
}
```

These are only three of the connector's write tools, and the blocks hold only on devices that receive them.